**`wait_answer` selection: one text per response**

`wait_answer` is chosen once for each Messages API response in Anthropic's Python loop for Claude async tools, and every `wait` call in that response receives the same text:

```python
if late_results:
    wait_answer = "A result arrived."
elif running:
    wait_answer = f"No news. The wait ended after {held_seconds} seconds."
else:
    wait_answer = "No call is running."
```

`late_results` holds final results just collected from background calls, `running` tracks calls in progress, and `held_seconds` is the whole number of seconds the hold lasted. Collected results take priority, even when other calls are still running.